While optimizing a weather app's caching layer, a coding agent measured one bottleneck, heard its reviewer model name another, and quietly changed course without mentioning its measurements.

The Claude API's advisor tool (beta, type `advisor_20260301`, header `advisor-tool-2026-03-01`) pairs an executor model doing the task with a stronger advisor. Anthropic's suggested advice-handling block, placed in the executor's system prompt directly after the timing block that says when to call, covers this conflict. It tells the executor not to switch silently and to make one more advisor call:

```text
"I found X, you suggest Y, which constraint breaks the tie?"
```

The advisor may have underweighted the evidence, and reconciling is cheaper than committing to the wrong branch. Otherwise the advice gets serious weight. The executor adapts when a step fails empirically or primary-source evidence contradicts a specific claim, and a passing self-test does not count as evidence against the advice.